During an upgrade of a PHP project to API version `2026-10-21` of the Claude API, a search for the old content type names finds code that has to be renamed. Uses of `MessageParam\Content` turn into `MessageContentParam`, and the beta counterpart `BetaMessageParam\Content` turns into `BetaMessageContentParam`. Include PHPStan annotations in the search, because the PHPStan types were renamed along with the classes. What was `ContentShape` is now `MessageContentParamShape`.